**Q: Is it true that AIG's chief executive judges the company's AI work by what it does for employees as well as customers?**

Yes. Eric Andersen, President and CEO of AIG, said in Anthropic's case study on the insurer that AIG's thinking about AI and its work with partners like Anthropic is simple: "it has to create value for clients and colleagues." He said every workflow AIG builds should help colleagues "work faster, smarter and more consistently," while improving the experience and outcomes for clients. Andersen listed what that means: better speed, sharper underwriting, more responsive claims service, faster turnaround times and greater confidence for the people and businesses AIG serves.